**Application event level (Claude Desktop)** is the Claude for Government setting that decides how much of Claude Desktop's own event log goes to the agency's telemetry collector, on top of usage telemetry. The choices are **Off**, **Errors only**, **Warnings and errors**, **Informational**, and **Debug**, with **Errors only** as the default. At **Informational** and **Debug**, the application events also include each conversation's title. The title text is sent only when **Prompts** is selected in **Telemetry content capture**.